**`manifest.json` in an MCP Bundle**

`manifest.json` is the required metadata file inside an MCP Bundle (`.mcpb`), the zip archive that packages a local MCP server for single-click installation in Claude Desktop. It describes four things: what the bundle does, how to run it, which tools it provides, and what configuration it needs. The MCPB CLI can generate the file:

```bash
npm install -g @anthropic-ai/mcpb
mcpb init
```